**`The last request was refused` on the VS Code sign-in screen**

`The last request was refused` is a message that Claude Code can show on its sign-in screen in VS Code. Recovery has two steps, in this order. First select **Cancel** on the sign-in screen. Then take the error shown in the conversation and look it up in the Claude Code error reference, whose table lists error messages with the section or step for each.